**Sorting a customer list by payment route**

Imagine four companies using your product. One buys prepaid credits from Anthropic, one receives Anthropic invoices for API usage, one pays through a cloud marketplace (AWS, Google Cloud, or Azure), and one has just a Claude subscription without its own Claude API access. Only the first two can have your app's Claude usage charged to their organizations, because only they pay Anthropic directly for the API. This is the eligibility rule of Linked billing, a Claude Platform OAuth feature in beta. You serve the other two with requests that you pay for, unless Anthropic has limited your organization to billing customers.